While writing an internal guide for sellers, a sales operations specialist sorts a plugin's tools by prefix and finds four that fit neither of her two main groups. The plugin is Draup for Sales, Draup's account intelligence listing in the Claude marketplace. Most of its tools start with `accounts_`, for individual companies, or `ecosystem_`, for industries. The remaining four form two pairs:

```
build_company_filters_v3
build_news_filters_v3
customers_deals_v3
deals_get_data_count
```

The first pair, `build_company_filters_v3` and `build_news_filters_v3`, are filter-building tools, one named for companies and one for news. The second pair, `customers_deals_v3` and `deals_get_data_count`, are deal tools. She can give them their own headings in her guide, taking care that `deals_get_data_count` is the only one of the four without the `_v3` suffix.